Max 20x is the former name of a paid Claude plan for individuals that is now called the Ultra plan. Existing Max 20x subscribers move to Ultra automatically, and their price does not change. Ultra includes 10 times the Pro plan's usage every week and, for verified accounts, has no five-hour limit.